Starting a Falcon Foundry app can begin with a plain description written in natural language. From that description, Claude uses the Foundry CLI (command-line interface) to scaffold the whole app, brings in OpenAPI specs so the app can integrate with APIs, and works out collection schemas. This prompt-driven way of building comes from the CrowdStrike Falcon Foundry plugin in the Claude marketplace.